**One profile for most customers, separate ones for a few**

Imagine an offering on Claude Platform with fifty end customers (your own customers), two of which store their own safety data and review their own Safety Cases. All fifty can be served with Enterprise Frontier Safeguards (EFS), provided those two are eligible. The two each get a separate user profile, and a single shared profile can cover the other forty-eight, for three in total. That arrangement is allowed for a non-promptable offering, with the shared user profile marked as non-promptable.